**`restart` or `up -d`? I never remember which one the self-hosted Claude Managed Agents Compose stack needs.**

Go by the file you changed. After editing the settings file, `compose.config.yaml`, restart the server from the directory that holds it. After editing `.env`, use `up -d`, since a restart doesn't reread `.env`.

```bash
# compose.config.yaml changed
docker compose restart cma-server
docker compose ps cma-server

# .env changed
docker compose up -d
```

The `ps` line matters. A restart succeeds even if the server can't start, so a clean exit proves little. Your change is only safely in when `docker compose ps cma-server` shows `healthy`.